**The 200 response of Validate Plugin Marketplace Archive**

Validate Plugin Marketplace Archive, a Claude API endpoint for Claude Enterprise organizations without HIPAA readiness enabled, answers with HTTP 200 and a JSON report of nine fields. The example below holds placeholder values:

```json
{
  "commit_sha": "9fceb02d0ae598e95dc970b74767f19372d61af8",
  "manifest_error": "manifest_error",
  "manifest_error_code": "marketplace_sync_manifest_not_found",
  "plugin_errors": [
    {
      "error": "error",
      "error_code": "marketplace_sync_plugin_missing_manifest",
      "name": "name"
    }
  ],
  "plugin_warnings": [
    {
      "name": "name",
      "warnings": [
        {
          "error_code": "marketplace_sync_zipball_symlink_dangling",
          "message": "message"
        }
      ]
    }
  ],
  "ref": "main",
  "total_plugin_count": 0,
  "type": "plugin_marketplace_validation_report",
  "valid": false
}
```

The `type` field always reads `plugin_marketplace_validation_report`. The report is not a stored object, so nothing in it can be retrieved afterwards.